HiDPI displays add a step when you act on a screen with coordinates from the Claude API. On these displays, screenshot pixels can differ from the logical coordinates of the screen. After converting Claude's pixel position to relative [0, 1] values and multiplying by the dimensions you're mapping onto, also divide by the display scale factor. The pattern comes up with the computer use tool, which gives Claude screenshot, mouse, and keyboard control of a desktop.

```python
def to_logical(rel_x, rel_y, screenshot_w, screenshot_h, scale_factor):
    return (rel_x * screenshot_w / scale_factor, rel_y * screenshot_h / scale_factor)
```